**Q: Cleanup script might delete the same service account membership twice. Will the second call fail?**

No. Removal through the Remove Workspace From Service Account endpoint of the Claude API's beta organization API is idempotent, meaning that repeating the call is safe. A request to `DELETE /v1/organizations/service_accounts/{service_account_id}/workspaces/{workspace_id}` returns 200 even if the service account was already removed from that workspace.

As a result, a 200 doesn't tell your script that this particular call changed anything. It also comes back when you target the service account's implicit membership in the default workspace, where the DELETE is a no-op and the membership persists. An archived workspace is a case that does fail: it returns 400.